When you review Anthropic's activity against your customer-owned Amazon S3 bucket (Enterprise Frontier Safeguards, in beta), you may want to know what kind of work a given call was part of. AWS CloudTrail logs each time Anthropic assumes one of your IAM roles, and that record includes a label for the type of work. All subsequent calls in the session repeat the same label. That label is the source identity.